**Does the Microsoft 365 connector in Claude Desktop handle SharePoint lists or OneNote yet? Our company runs Claude through its own inference provider.**

Yes. On Dec 10, 2026, the Claude changelog announced that the built-in Microsoft 365 connector in Claude Desktop on third-party (3P) now works with SharePoint lists and HTML pages, OneNote, and sharing links. Claude Desktop on third-party (3P) is the version for organizations like yours, which route Claude Desktop through their own inference provider. The new abilities apply only as far as the connector's permission settings allow, so what you can use depends on what your admin has chosen in the connector's scope setting.